Before connecting anything to Claude, Samir, a software tester by profession, reads the list of tools it exposes. He wants to try trading rules against past Hyperliquid data, so he looks for the tools that deal with historical testing.

He is reading the Claude marketplace listing for Keel, a plugin for building and backtesting strategies for Hyperliquid crypto perpetual futures (perps). Five of Keel's listed tools share the backtest prefix:

```
keel_backtest_compare
keel_backtest_positions
keel_backtest_run
keel_backtest_summarize
keel_backtest_watch
```

A backtest runs a strategy over past market data. Keel's listing says that a user describes a strategy, and Claude builds it, backtests it on real Hyperliquid history with fees and slippage, and explains the results. Users can also compare runs side by side. Samir notes the listing's warning as well: backtest results do not predict future returns.